"Inference provider" is the term that self-hosted Claude Managed Agents uses for whichever service responds to the server's model calls. Unless you configure a different one, that service is the Claude API, which is also the only choice under which the server has a direct connection to Anthropic. Picking Microsoft Foundry moves the connection to Microsoft Foundry. It does not take Anthropic out of the picture, because Anthropic continues to operate the model and to process the calls.